**When an SSH host's settings displace the organization's sandbox policy**

A remote host can have Claude Code managed settings of its own. They may loosen the sandbox, switch it off, or replace the Claude Desktop policy without naming the sandbox at all. Commands listed in `sandbox.excludedCommands` count too when `sshHostSandboxUnavailable` is `refuse`. Claude Desktop 2.26454.0 or later then tells the SSH session that the sandbox policy "isn't fully applied" on the host, except that versions from 20.24353.0 omit the message where the host's settings turn the sandbox off. The `reason` sent to the OpenTelemetry collector is `overridden`.